**Declaring an action's inputs and label**

A one-click action in Anthropic's Email Agent Demo has to state which inputs it takes. Each input gets a type of string, number or boolean and a description, may restrict values with `enum` or set a `default`, and is listed under `required` if mandatory:

```typescript
parameterSchema: {
  type: "object",
  properties: {
    paramName: { type: "string", description: "Parameter description" }
  },
  required: ["paramName"]
}
```

This `parameterSchema` sits beside `id` (kebab-case and user-specific), `name` (shown in the UI), `description` and an optional emoji `icon`. Together they form the exported `config: ActionTemplate`, in a file that imports `ActionTemplate`, `ActionContext` and `ActionResult` from `"../types"`.